**Canopy build plan: modals and slide panels**

Canopy's build plan (`prompts/canopy/BUILD_PLAN.md` in Anthropic's archived `riv2025-long-horizon-coding-agent-demo` repository) defines two kinds of overlay for the JIRA-like app. Modals sit on an rgba(0, 0, 0, 0.5) backdrop, with a 12px border radius and 24px padding. Their maximum width is 500px for small, 680px for medium and 900px for large, and they open with a 200ms fade-in that scales up from 0.95. Slide panels are 680px wide. They slide in from the right over 250ms ease-out and slide out over 200ms ease-in.